Before her team's next month-end close, a finance operations manager named Leila wants a checklist of the kinds of systems that Anthropic's finance plugin can refer to, so she can match each one to something her company already runs.

The finance plugin in the `anthropics/knowledge-work-plugins` GitHub repository defines six connector categories. Each has a placeholder, a name starting with two tildes that plugin files use in place of whatever tool the user connects:

| Category | Placeholder |
|---|---|
| Data warehouse | `~~data warehouse` |
| Email | `~~email` |
| Office suite | `~~office suite` |
| Chat | `~~chat` |
| ERP / Accounting | `~~erp` |
| Analytics / BI | `~~analytics` |

The plugin uses categories because its workflows are tool-agnostic, meaning they are not tied to specific products. Leila can write her company's system beside each of the six rows.